**Q: Our RavenDB cluster has been acting up and I'd love to have an AI agent dig into it. If I hook up the RavenDB plugin from the Claude marketplace, what can the agent see?**

After you point the RavenDB MCP diagnostics server at a cluster, your agent can inspect several kinds of state: cluster, database, index, task, storage and performance. It can also look at logs, support packages and read-only data. The plugin is a local server that exposes these views as MCP tools, which the agent calls while it investigates. So if you suspect an index problem or a performance issue, the agent can check index state and performance state directly, alongside the logs, instead of relying on what you paste into the chat.